After a partly failed contact import into TRES Finance, the suggested fix is to rerun the import with the same CSV or XLSX file. Rows that succeeded the first time are simply updated on the second run, because the mutation is idempotent for names: repeating it leaves the same name in place. This retry advice comes from the `tres-import-contacts` skill in the TRES Finance plugin for Claude Code.